A public library's catalog tool asks Claude for book records in XML. Replies often begin with a polite sentence such as "Here is the record you asked for," so the developer wrote code that deletes everything before the first `<` character.

Prefilling addresses this on models that support it. To prefill is to start the `Assistant` turn yourself with the format you want. Doing so bypasses Claude's friendly preamble and enforces your structure. For the catalog, the `Assistant` turn could begin with:

```xml
<record>
    <title>
```

The reply then carries on inside the record, with no introductory sentence to strip.

Check the model before relying on this. Prefilling is not supported on Claude 4.6 and later models or on Claude Mythos Preview. On those, use structured outputs on models that support it, or put the format instructions in the system prompt.